**Two Routes to Adoption at Vanta: Product Feature and Developer Tooling**

Vanta, a trust management platform, adopted Claude in two places, according to its Claude customer case study. One was a customer-facing feature that generates remediation instructions, which are fixes for failed compliance tests. The other was the coding work of Vanta's own engineers.

| | Remediation feature | Internal development |
|---|---|---|
| Who uses it | Vanta's customers | Vanta's engineers |
| What was adopted | Claude, for generating fixes | Claude 3.7 Sonnet with Cursor |
| What made the case | Formal evaluation against other models | The quality of the code produced |

The first route ran through measurement. Vanta selects AI models with an “eval driven framework”, which means running extensive tests with golden datasets (reference data for evaluation) to find the best fit for a specific customer problem. Claude stood out when Vanta evaluated models for the remediation feature.

The second route ran through experience. Iccha Sethi, VP of Engineering at Vanta, said, “Our team had previously tried alternatives and remained skeptical of code generation tools.” In Sethi's account, the high-quality code from Claude 3.7 Sonnet built trust among Vanta's engineers in AI coding tools. Vanta reported dramatic improvements in developer productivity from using Claude 3.7 Sonnet and Cursor.

Two figures in the case study describe the internal side. Developer adoption of AI tools at Vanta rose 113% in 2 months, and the team's Slack channel for AI experimentation went from 30 to more than 130.